**Relayed follow-ups, and the Claude Sonnet 5.5 and Claude Haiku 5.5 exception**

A mid-conversation system message placed after the next tool result can relay something the user typed while tools were still running in a Claude Messages API agent loop. A model such as Claude Opus 5.6 can then fold the input into its current work instead of switching to it as a fresh request. Claude Sonnet 5.5 and Claude Haiku 5.5 need a different placement: append the user's words as a `text` block after the last `tool_result` in the same `user` message.